**Q: I have a well-defined job in my GitHub repo that I'd like to hand to Claude Code and look at later. Which feature fits?**

Use a cloud session. Claude Code cloud sessions run a task in a fresh cloud sandbox cloned from GitHub, and they are good for delegating self-contained async work that you check on later.

The sandbox starts fresh from the GitHub clone, so it isn't the local session you may already have open. If the work depends on that running session, two other Claude Code features apply. Remote Control lets you drive your local session from claude.ai or the Claude mobile app, and channels (a research preview) push outside events into it.